"Give Claude tasks in voice mode" is an entry in Anthropic's Claude changelog, dated December 11, 2026 and labeled Beta. It announced that people talking with Claude in voice mode could now ask it to make or update documents, presentations and spreadsheets, and continue the conversation while Claude works. The entry is filed under the Claude product, the Voice feature, and the Individual and Team account types.